Lena, a freelance developer, is building a small dashboard that shows a client how many tokens their Claude organization uses and what that costs. Before writing the first call, she checks whether the requests need anything special added to them.

They do. Anthropic's Usage and Cost Analytics API was released in beta on October 29, 2026, and requests to it need a specific header:

```
analytics-usage-cost-2026-08-24
```

Lena includes that header on every request her dashboard makes. The date inside the header, 2026-08-24, is part of the exact string and differs from the announcement date, so she copies it as written. The client could be on Claude Console or on Claude Enterprise, since the API covers both kinds of organization through the same endpoints.